Access Transparency approval is Anthropic's sign-off that an organization should confirm before it attaches a customer-managed encryption key (CMEK). Access Transparency is the record of human access to covered content by Anthropic personnel. The approval comes included with Enterprise Frontier Safeguards and with Enterprise Data Controls. An organization that has neither requests it from its Anthropic account representative. Holding the approval is different from having the feature running: by itself, the approval doesn't turn on Access Transparency.